Some details that identify a nonconformance may be null: the part revision (`part_revision`), the production work order (`production_wo` / `production_wo_verbatim`), the lot that drives traceability scope (`lot_number` / `lot_number_verbatim`) and the routing step where the problem was found (`operation`). These carry the behavior "Degrades." Others are required: `ncr_ref`, `contract_version`, `site`, `part_number` / `part_number_verbatim`, `found_by`, the zoned timestamp `found_at`, and `disposition_pending`, true until the disposition is decided elsewhere. Together they make up the identification table of the NCR contract in Anthropic's claude-for-manufacturing plugin.